Marta's release-automation agent tracks a dozen steps, and one of them has become unnecessary. She looks for a separate tool that removes a step. In the TypeScript Agent SDK, removal goes through `TaskUpdate`, which patches one task by ID.

Only `taskId` is required. The optional fields are `status`, `subject`, `description`, `activeForm`, `addBlocks` and `addBlockedBy` (both string arrays), `owner` and `metadata`. The `status` field accepts `"pending"`, `"in_progress"`, `"completed"` or `"deleted"`, and the last value removes the task:

```json
{ "taskId": "<task ID>", "status": "deleted" }
```

Model choice matters here. From Claude Code v2.1.268, bundled from SDK v0.3.268, `TaskUpdate` is on by default only for Claude Opus 4.7, Claude Sonnet 4.6, Claude Haiku 4.5 and earlier models; others require opting in. With `CLAUDE_CODE_ENABLE_TASKS=0` set, Claude Code provides `TodoWrite` instead.